**Q: I work in pharma and need to follow new research in my area. I thought Claude could only tell me what it learned in training. Is that still true?**

Not when the Scholar Gateway connector by Wiley is set up. One of its common uses in Claude is getting information on the latest research in a particular field of medicine or pharmaceuticals. Scholar Gateway (Beta) searches current literature from Wiley journals and research databases instead of relying on general AI knowledge, and new articles are added all the time.

Answers come with verifiable citations and DOI links. The Beta includes Wiley content only, so it won't surface research from other publishers, and you need a Wiley subscription that allows AI access.